Self-hosted worker credentials are affected when the worker runs inside a `limited` cloud sandbox in Claude Managed Agents (beta). The worker's tool results go out as session events, and sending session events is a Claude API call that fails from such a sandbox whichever organization is involved. Expect 400 with a credential from the session's organization, and 400 or 403 with one from another organization. The error reaches sandboxes in stages from December 14, 2026.